**Getting name groups back as typed objects**

A backend developer asks Claude to group company names that refer to the same firm, then picks the groups out of the reply with regular expressions that keep breaking.

Structured outputs remove that parsing. In the Claude Cookbook knowledge graph guide, the Anthropic Python SDK's `client.messages.parse()` takes a Pydantic model as `output_format`, and the response is guaranteed to validate against that schema. For entity resolution, which means grouping aliases under one canonical name, the guide uses Claude Sonnet:

```python
import anthropic
from pydantic import BaseModel

client = anthropic.Anthropic()
SYNTHESIS_MODEL = "claude-sonnet-5-5"

class Cluster(BaseModel):
    canonical: str
    aliases: list[str]

class ResolvedClusters(BaseModel):
    clusters: list[Cluster]

response = client.messages.parse(
    model=SYNTHESIS_MODEL,
    max_tokens=4096,
    messages=[{"role": "user", "content": prompt}],
    output_format=ResolvedClusters,
)
clusters = response.parsed_output.clusters
```

Here `prompt` is the text that lists the entities and asks Claude to cluster them. Each item in `clusters` exposes `.canonical` and `.aliases`.